Trusting another organization is not enough to let sandbox code fire that organization's automation in one specific case. From a `limited` cloud sandbox in Claude Managed Agents (beta), the trigger request returns 403 because the token used for it counts as a key from outside the session's organization. The case is the request that triggers a Claude Code routine, and its error rolls out gradually beginning December 14, 2026.